**Targeting a workspace in a federated token exchange from Python**

Directing the OIDC federation token exchange at a particular workspace became possible in the Anthropic Python SDK on 2026-05-05, with version 0.99.0. The release before it, dated 2026-05-04, let headers be set via environment variables and gave the client three authentication features: auth profiles, interactive OAuth and Workload Identity Federation. That earlier release was 0.98.0.